Halfway through renaming a resource from its beta type to the stable one, a site reliability engineer named Aiko is tempted to slip an unrelated edit into the same run. She also sees one planned update that she didn't expect.

When moving a resource out of beta with the Anthropic Terraform provider, she should check that the plan has nothing to add, change, or destroy, and apply it before any other change. There is one exception: a resource with a value that the configuration marks as sensitive plans an update that changes nothing, which explains what Aiko saw.

The order matters because Terraform doesn't carry `sensitive` marks across a change of type. Until the move is applied, a plan that changes or destroys the resource shows the old value. Aiko applies the `moved` block alone and saves her edit for the next run.